The Template Creation Guide is part of the legal-response skill in Anthropic's Legal Productivity Plugin. It has Claude help a user build a new response template in six steps: define the use case, identify required elements, define variables, draft the template, define escalation triggers (the situations that should not use the template) and add metadata. The metadata covers the template name and category, version number and last reviewed date, author and approver, and a follow-up actions checklist.